**`Invalid auth token · Fix external auth token`**

This Claude Code message concerns a bearer token taken from one of two environment variables, `ANTHROPIC_AUTH_TOKEN` or `CLAUDE_CODE_OAUTH_TOKEN`.

```text
Invalid auth token · Fix external auth token
```

It means the token contains a character that an HTTP header can't carry: a line break, a NUL byte, or a character above `U+00FF`. Claude Code stopped the request before sending it. The check behind the message runs for requests to the Claude API directly or through an LLM gateway.